**I assumed an oversized MCP reply just gets cut off at the limit and the agent sees the first chunk. True for self-hosted Claude Managed Agents?**

No, exceeding the limit doesn't produce a partial result. If a Model Context Protocol (MCP) server sends your self-hosted Claude Managed Agents server a response over 8 MiB, the response is refused, and what the model reads is an error instead of the MCP tool's result.

You may be thinking of a separate behavior that applies to accepted responses. Long results are shortened: the server stores up to 8 MiB, but the model might read only part of that. So a long result within the limit can reach the model partially, while one beyond 8 MiB reaches it as an error.